Gardeners using an irrigation planner often add a detail after the first reply, such as a sloped bed. The Python developer rebuilds the history from the reply's visible words alone, so Claude's earlier working is lost.

With the Claude Messages API, the whole response goes back into `messages`. That includes thinking blocks, which carry a signature, an encrypted copy of the full thinking that Claude can pick up later:

```python
first = client.messages.create(
    model="claude-opus-5-6",
    max_tokens=16000,
    thinking={"type": "adaptive"},
    messages=messages,
)

messages.append({"role": "assistant", "content": first.content})
messages.append({"role": "user", "content": "The tomato bed is on a slope."})

second = client.messages.create(
    model="claude-opus-5-6",
    max_tokens=16000,
    thinking={"type": "adaptive"},
    messages=messages,
)
```

Sending `first.content` intact lets Claude keep its earlier reasoning. The blocks must go back unchanged, even the empty ones. If the planner later adds a rainfall lookup tool, the blocks become required whenever tool results are returned.